Claude enterprise search, the "Ask Your Org" project on Team and Enterprise plans, keeps search history private in the same way as other Claude conversations. Conversations within the project are private to you unless you choose to share them manually. One qualification applies on Enterprise plans: there, conversations follow your organization's data retention policies.